**Design note: where to place cache breakpoints in a reminder assistant built on Claude**

*Context.* The assistant, written in Python, sends Claude three tools, a system prompt and a growing conversation. It uses prompt caching, in which a cache breakpoint (the `cache_control` field) marks the end of the content whose processing work is stored for reuse.

*Constraint 1: order.* Claude receives the request as one joined sequence with tools first, the system prompt second and messages last. A breakpoint reaches backward through that sequence and never forward.

*Constraint 2: quantity.* Four breakpoints is the maximum per request. That allowance gives fine-grained control, because markers can follow the boundaries between stable and changing content.

*Decision 1: mark the final tool.* The tool list is fixed, so its last schema carries a breakpoint (the first two names are schema variables, and `{ ... }` abbreviates the input schema):

```python
tools = [
  add_duration_to_datetime_schema,
  get_current_datetime_schema,
  {
    "name": "set_reminder",
    "description": "Sets a reminder...",
    "input_schema": { ... },
    "cache_control": {"type": "ephemeral"}
  }
]
```

Given the ordering, this marker caches everything up to `set_reminder` and neither the system prompt nor the messages. A changed assistant message in the next request comes after the marker and does not disturb the match on the tools.

*Decision 2: mark a block in the conversation.* A breakpoint is not confined to the message that holds it. It spans messages, and the cached stretch may contain Claude's own assistant messages alongside user messages. A marker on a recent text block therefore covers the earlier turns from both sides.

*Result.* Two of the four breakpoints are in use, and two are held for other stable parts such as the system prompt.